**Q: I saw the International Rescue Committee listed as an Anthropic customer. Who are they, and how big is their operation?**

The International Rescue Committee (IRC) is a large nonprofit that delivers health care and humanitarian aid in some of the hardest places to work. According to Anthropic's customer case study, it serves 16.8 million people annually through more than 2,700 health facilities in 40 countries. The IRC is a Claude Enterprise customer. At that scale, its teams depend on timely, practical data to adopt programs, target outreach, and plan staffing and supplies, and the IRC used Claude to build offline dashboards for its health data.